Running on a member's own computer isn't enough to make a Claude Code session part of Claude Code (local mode), which takes in just the terminal and Claude Desktop's Code tab. In Claude Enterprise, a session can even receive the HIPAA configuration and remain outside the Business Associate Agreement (BAA) with Anthropic. This is the case for the VS Code and JetBrains extensions: members can use them once the configuration is applied, but they are rated Not covered, so protected health information stays out.